`release-process/` illustrates what a repository skill can contain in Claude Managed Agents (beta). The directory lives under `.claude/skills/` in a GitHub repository mounted on the session. It holds a `SKILL.md` file, written in the same format as a custom skill that you upload to your workspace, and it can also ship scripts and resources. Here a shell script sits in a `scripts` subfolder beside the skill file:

```
.claude/skills/release-process/SKILL.md
.claude/skills/release-process/scripts/run_checks.sh
```